To see what happened when Claude ran code on the server through the Claude API's code execution tool, a Go program walks every content block of the response and branches on its concrete type. The Anthropic Go SDK supplies that type through `AsAny()`. One case catches the call itself, and two catch results.

```go
for _, block := range response.Content {
    switch block.AsAny().(type) {
    case anthropic.ServerToolUseBlock:
        // the server tool call
    case anthropic.BashCodeExecutionToolResultBlock:
        // a result
    case anthropic.CodeExecutionToolResultBlock:
        // a result in the other form
    }
}
```

The expression that drives the branching is `block.AsAny().(type)`.